**`anthropic-efs-<role_digest>-transcripts` and `anthropic-efs-<role_digest>-review`**

These are the IAM names of the transcripts and review roles in the Amazon S3 Terraform file for Enterprise Frontier Safeguards (EFS), with `<role_digest>` standing for the file's `local.role_digest` value. They are declared apart from the five retained-data roles (`aws_iam_role.anthropic`) and depend on them:

```hcl
for_each   = local.transcripts_and_review_roles
depends_on = [aws_s3_bucket_policy.retention, aws_iam_role.anthropic]

name        = "anthropic-efs-${local.role_digest}-${each.key}"
```

A destroy of the five removes these two as well. The excerpt is from a review-only copy; customers run only the file from the **Connect storage** dialog box.